How does a partial answer from Claude get to an application while the rest is still being generated? The Claude Messages API can deliver a response bit by bit, using server-sent events as the transport. This mode of delivery is called streaming. It is also the setting where time to first token (TTFT), the time from sending the prompt until the first token is generated, is particularly relevant.